An office manager types, "Welcome kits for three new hires starting Monday." He dislikes assistants that reply with five clarifying questions before showing a single product.

Once a request names the goal, the `planning-goals` skill of the shopping agent in Anthropic's commerce-agents repository has Claude frame and fill the plan in the same turn. That means running the searches and proposing one step per day, person or slot, here one per hire, with items already attached. Gaps and substitutions in the catalog do the work a question would otherwise do. Smaller choices inside a step, such as how many notebooks to include or whether a step is wanted at all, are written on that step as assumptions. They are not a reason to hold the items back, so the manager gets a full draft to react to.